`supervisor-review-queue` is a skill in Claude for Law School Clinics, the `legal-clinic` plugin in Anthropic's `claude-for-legal` GitHub repository. It serves as the supervising professor's review queue: work that law students produce waits there for the professor's approval before it goes to clients or courts. The skill's description says to use it when the professor wants to see what is waiting for review, approve an item, edit an item and then approve it, or return an item. It is active only in clinics that chose the "formal review queue" supervision style.